After an acquisition, staff engineer Rafael looks after two codebases: the main product on GitHub and the acquired team's service on GitLab. Developers from both sides want to hand Claude work in Slack, and they are asking him what to expect.

Claude Tag can connect to both as code tools, with read and write as the recommended access, but what each adds differs. On GitHub, Claude works through the Claude GitHub App and gains branches, pull requests, review, and CI follow-through. On GitLab, Claude works through GitLab's API and gains issues, merge request comments, and pipeline checks. Rafael can tell the GitHub developers to ask Claude for a branch and a pull request, with follow-through on CI. The GitLab developers can ask it to work with issues, comment on merge requests, and check pipelines.